# Questions about tool search on gateways and Microsoft Foundry

Tool search is the Claude Agent SDK feature that withholds tool definitions and lets the agent discover them on demand. The `ENABLE_TOOL_SEARCH` environment variable, passed in the `env` option of `query()`, controls it.

**My requests go through an LLM gateway set with `ANTHROPIC_BASE_URL`. Do I have to enable tool search?**
On Claude Code v2.1.304 or later, no setting is needed, because tool search is on by default behind the gateway. The gateway itself may reject it, however.

**Why do older gateway setups set the variable explicitly?**
Before v2.1.304, the SDK turned tool search off behind an `ANTHROPIC_BASE_URL` gateway. It stayed on only when `ENABLE_TOOL_SEARCH` was `true`, `auto`, or `auto:N`, where N is a custom percentage of the context window.

**Does tool search work on Microsoft Foundry?**
It isn't supported on Foundry deployments hosted on Azure, which reject it on the server side. The SDK notices the rejection and loads tool definitions upfront for that deployment instead.

**Can `ENABLE_TOOL_SEARCH=true` force it on for such a deployment?**
No. The rejection originates in the Azure-hosted deployment, so the variable can't override it.

**How do I turn tool search off deliberately?**
Set `ENABLE_TOOL_SEARCH` to `false`. All tool definitions are then loaded into context on every turn. In the Python SDK, the setting looks like this:

```python
options = ClaudeAgentOptions(env={"ENABLE_TOOL_SEARCH": "false"})
```

Python merges this `env` on top of the inherited environment. In TypeScript, `env` replaces the subprocess environment, so include `...process.env` alongside the setting.